**A long-lived API key nobody wants to hand over**

Priya runs the platform team at a freight company. Her dispatchers want Claude, working in their Slack channel, to look up shipment status in an internal system. The obvious route is to paste a permanent key into Claude's settings, and Priya would rather not maintain one more secret.

Claude Tag's Federated agent access fits her case. In Slack channels, Claude Tag acts under its own agent identity rather than as any person. Federated agent access lets that identity prove itself to the company's systems with a short-lived, signed identity token, so no credential has to be stored in Claude. Her system checks the token and decides what the agent may do.

It works in Slack channels. It doesn't work in one-to-one direct messages from members who have connected a Claude account, because those run under the individual's own account.